**Q:** Hooking Claude up to an MCP server from a Java app. I have no idea what the classes are called or what else in my code has to change. Pointers?

**A:** The Claude API Java SDK has two MCP types you'll want to know: `BetaRequestMcpServerUrlDefinition` and `BetaMcpToolset`. Both are imported from `com.anthropic.models.beta.messages`, which makes them beta-endpoint types.

That placement dictates two further choices. Send the request through `client.beta().messages()`, and build it with the beta `MessageCreateParams` from the same package, not the non-beta class of that name in `com.anthropic.models.messages`.

```java
import com.anthropic.models.beta.messages.BetaMcpToolset;
import com.anthropic.models.beta.messages.BetaRequestMcpServerUrlDefinition;
import com.anthropic.models.beta.messages.MessageCreateParams;
```

The MCP connector, which is beta, combines `.addMcpServer(...)` with `.addTool(BetaMcpToolset.builder().mcpServerName(...).build())`.